"What do I have to pass in to look this up?" asks a junior developer at a publishing house, who is writing her first configuration that reads the place her company's traces are exported to.

The `anthropic_beta_telemetry_destination` data source of the Anthropic Terraform provider (public beta) needs very little. It has one required argument, `destination_id`, a string that holds the ID of the OpenTelemetry destination in the form `tdst_...`.

```hcl
data "anthropic_beta_telemetry_destination" "traces" {
  destination_id = "tdst_..."
}
```

It also accepts one optional argument, `betas`, a list of strings. These values are sent in the `anthropic-beta` header in addition to the provider's own `betas`, so they add to what the provider already sends. Everything else in the schema is read-only and comes back from the lookup.